Tom is wary of letting software loose on his laptop, and he wants a say over each program before Claude touches it. Computer use in the Claude Desktop Code tab, which lets Claude open apps and control the screen, asks on a per-app basis. It is offered on macOS and Windows for Pro, Max, and Ultra plans, and in public beta for Team and Enterprise.

When Claude needs an app for the first time, a prompt shows up in the session. Tom can click **Allow for this session** or **Deny**, and the prompt states what level of control Claude would get over that app. Some apps reach far into the machine, such as terminals, Finder or File Explorer, and System Settings or Settings. Their prompts carry an extra warning, so Tom can see what approval grants before he clicks.